`mail.from` sets the sender of the emails that a self-hosted Claude Managed Agents server sends, such as risk detection alerts. It is one of the three required email settings and has no default, so an operator always chooses it. The value is the address alone, like `cma-server@example.com`, because a display name isn't allowed. The matching environment variable is `CMA_MAIL__FROM`, although Docker Compose and Kubernetes deployments put this setting in the settings file.